**One helper that logs every deletion**

Chloé wrote a small PHP helper that runs after any removal (a skill, a batch of messages and so on) and logs the generic identifier from the reply. She wants to know whether she can keep relying on that one field.

The Anthropic PHP SDK has been replacing it with resource-named ID fields, which carry the resource in their name:

- Version 1.21.0 (2026-12-14) added `skill_id`, `message_batch_id` and similar fields to delete responses and deprecated their `id`.
- Version 1.23.0 (2026-12-18) did the same for Claude Tag delete responses.
- Version 1.24.0 (2026-12-21) extended the change to more delete responses.

Since `id` is deprecated on these responses, Chloé changes the helper to read the named field for each resource: `skill_id` after deleting a skill, `message_batch_id` after deleting a message batch.